Two co-founders run their entire product from a repository and a handful of GitHub Actions pipelines. One of them has heard that Claude can be called without stored keys, but he assumes that sort of setup is meant for large companies with dedicated security staff.

Anthropic presents Workload Identity Federation (WIF) as suited to both ends of that range. Its June 17, 2026 announcement addresses organizations from "a two-person startup running GitHub Actions" to "an enterprise with detailed credential policies," and says either can authenticate with the Claude Platform the same way it authenticates with the rest of its stack. For the founders, that means their pipelines present a GitHub Actions token, one of the identities WIF accepts, and receive a short-lived, scoped credential in place of a static API key.